An architecture review is coming up at an electric vehicle charging operator, and the system overview has a gap. Drivers' tickets enter the help desk, agents work from queues, and a script that asks Claude for each ticket's intent sits unconnected to either.

Proper integration means deciding how that Claude-based ticket routing script fits into the architecture of the wider ticket routing system. Anthropic describes two ways to do it. In the push-based way, the support ticket system (Zendesk, for example) triggers your code with a webhook event sent to your routing service, which classifies the intent and routes the ticket. In the pull-based way, your code pulls the latest tickets on a given schedule and routes them at pull time.

For the review, the developer notes that both need the script wrapped in a service and that the ticketing system's APIs determine the choice.